# Exercise: predict the rescue clause in the Anthropic Ruby SDK

The handler below wraps a Claude API call. Ruby runs the first `rescue` clause that matches, and each class catches its subclasses.

```ruby
begin
  # Claude API call
rescue Anthropic::EnforcedSpendLimitReachedError  # A
rescue Anthropic::Errors::RateLimitError          # B
rescue Anthropic::Errors::InternalServerError     # C
rescue Anthropic::Errors::APIStatusError          # D
rescue Anthropic::Errors::APITimeoutError         # E
rescue Anthropic::Errors::APIConnectionError      # F
end
```

Name the clause for each failure:

1. The API answers 529.
2. The API answers 404.
3. The API answers 402.
4. An error event arrives inside a stream.
5. The SDK stops waiting for a response.
6. The connection drops in mid-stream.

**Answers**

1. C. `InternalServerError` takes every 5xx. To single out 529 or 504, add `OverloadedError` or `GatewayTimeoutError` above it.
2. D. `APIStatusError` takes every error response. A narrower choice is `NotFoundError`. Its siblings in `Anthropic::Errors` are `BadRequestError` (400), `AuthenticationError` (401), `PermissionDeniedError` (403), `ConflictError` (409), `ContentTooLargeError` (413), `UnprocessableEntityError` (422) and `RateLimitError` (429). Clause A shows that a class for one error code sits outside that module.
3. D. Status 402 has no class, so compare the error's `status`.
4. D. A stream error event never matches a status class or an error code's class, which rules out A, B and C. Its HTTP status is the stream's 200 or is missing. Read the error's `type` to tell such events apart. In Ruby, `type` and `error_code` are symbols, so compare them with symbols and not strings.
5. E. This is a client timeout. F would also catch it, which is why E comes first.
6. F. `APIConnectionError` covers every connection failure, including this one.

A single `rescue Anthropic::Errors::APIError` would catch all six failures.